**Q: Can someone give me a cheat sheet? `aws-external-anthropic` shows up in several forms and I keep pasting the wrong one.**

Claude Platform on AWS uses four distinct strings built on that name:

| String | What it is |
| --- | --- |
| `aws-external-anthropic` | SigV4 service name, used when signing requests |
| `aws-external-anthropic.{region}.api.aws` | Base URL hostname, also the private DNS name |
| `com.amazonaws.{region}.aws-external-anthropic` | AWS PrivateLink endpoint service name |
| `aws-external-anthropic.amazonaws.com` | Service principal for CMEK key policies |

The bare name ends the cURL `--aws-sigv4` value, and a wrong one there yields only a generic signature-rejection error. The `com.amazonaws` form is for creating an interface VPC endpoint. The principal goes in the policy of an AWS KMS key used as a customer-managed encryption key (CMEK), and it contains no region.